**My notebook cell is stuck on [*] during a Skills call. Should I stop it?**

*First time trying this! It's been sitting there for a while and I'm tempted to hit interrupt and rerun.*

Leave it running. A notebook cell shows `[*]` while it executes, and you may see an "Executing..." status for 1-2 minutes. Creating documents with Claude Skills, a beta feature of the Claude API, means running code and writing a file, which typically takes 40 seconds to 2 minutes. The Claude Cookbook Skills tutorial of October 14, 2025 warns against interrupting the cell and says to let it finish fully. It also suggests beginning with a minimal example to verify your setup, then adding features one step at a time. Very complex documents may run longer, so keep early examples focused.